**Should I leave old `cache_control` markers in place forever? I'm worried that moving one counts as editing the prompt on the Claude API.**

Moving the marker doesn't cost you the cache. In a multi-turn conversation, the usual pattern puts the `cache_control` breakpoint on the last content block of the newest turn, so its position changes from one request to the next. Blocks that carried the marker earlier are still cache hits. The confusion usually comes from payload diffs: the relocated marker appears as a difference between every adjacent pair of requests, which makes it look guilty. It isn't an invalidator. When you compare payloads to hunt for a Claude API cache miss, delete the markers before diffing and look at whatever divergence remains.